**Removing deleted users from a per-actor cost report**

A Claude API cost report grouped with `group_by[]=actor` includes deleted users by default. They can be dropped, and the removal touches only `user_actor` rows marked `deleted: true`. Other actor types and null-`actor` rows stay in place. Pages may then come back shorter than `limit`, so rely on `has_more` and `next_page` rather than the row count. The switch is `exclude_deleted_users=true` on the beta Get Cost By Dimension endpoint, `GET /v1/organizations/analytics/cost`, and it needs that `actor` grouping in the request.